`"fast"` is the value of `model.speed` that puts a Claude Managed Agents agent on fast mode premium pricing. Session tokens are otherwise billed at the standard rates of the model, subject to rules such as the prompt caching multipliers. Fast mode pricing is among the rules that carry over to Managed Agents sessions, and the agent's `model.speed` field decides whether it applies.